`/subpoena-triage`, a skill in Anthropic's claude-for-legal litigation-legal plugin, finishes by handing off to other commands, each under its own condition:

```
/legal-hold --issue
/matter-intake
/matter-briefing [slug]
```

The first applies if a legal hold is not in place. The second applies if the subpoena's materiality warrants it. The third is for a party subpoena, meaning one in a litigation where the company is a party, that belongs to an existing matter.